**Preloading a Managed Agents container**

An agent often needs code in front of it from its first step, whether a couple of separate files or a whole GitHub repository. Claude Managed Agents handles both cases with one field supplied at session creation, and the data is in the container ahead of the agent's start. That field is `resources`, passed in Python to `client.beta.sessions.create`. The example mounts one uploaded file; cloning a GitHub repo instead is done through this same parameter.

```python
session = client.beta.sessions.create(
    environment_id=env.id,
    agent={"type": "agent", "id": agent.id, "version": agent.version},
    resources=[{"type": "file", "file_id": calc_file.id, "mount_path": "calc.py"}],
    title="Preloaded run",
)
```